Ongoing vulnerability coverage without manual kickoffs comes from configuring scans that recur on a schedule. A team interested in only one part of its codebase can also limit a scan to a specific directory. Both options are supported by Claude Security, the Anthropic product that is in public beta for Claude Enterprise.